**Troubleshooting SSE MCP servers in Claude Code plugins**

The SSE troubleshooting guidance in the plugin-dev mcp-integration reference addresses two problems with hosted MCP (Model Context Protocol) servers that use Server-Sent Events. For a refused connection, it advises checking that the URL is correct and accessible, verifying that the HTTPS certificate is valid, checking network connectivity and reviewing firewall settings. For an OAuth failure, it advises clearing cached tokens, checking OAuth scopes, verifying redirect URLs and re-authenticating.